# Design Note: Extracting Data from Claude in a Ruby Service

**Goal.** The service needs Claude's answers as data that other code can consume.

**Decision.** It uses structured outputs in the Anthropic Ruby SDK. Setting `output_config` on a request constrains the response to a JSON schema, so pulling out fields becomes simpler than reading free text.

**Format definition.** `output_config` allows a class, as `{format: MyModel}` where `MyModel` inherits from `Anthropic::BaseModel`, or a raw JSON schema, as `{format: {type: :json_schema, schema: {...}}}`. The service takes the class form, which keeps the definition in Ruby.

```ruby
class Output < Anthropic::BaseModel
  required :value, Float
end

message = anthropic.messages.create(
  model: "claude-sonnet-5-6",
  max_tokens: 1024,
  messages: [{role: "user", content: "give me a famous number"}],
  output_config: {format: Output}
)

message.parsed_output # an Output instance, or nil
```

`anthropic` is the service's `Anthropic::Client`.

**Failure handling.** The parsed value can also be read from the text block through `TextBlock#parsed`. On success it is the model instance. On a parsing failure it contains `{error: "error message"}`, and the service logs that value.

```ruby
parsed = message.content.grep(Anthropic::Models::TextBlock).last.parsed
warn(parsed[:error]) if parsed.is_a?(Hash)
```

Callers must not assume that `parsed` is always an `Output`.

**Token counts.** Where the service counts tokens ahead of a request, it includes the format, because `anthropic.messages.count_tokens` supports `output_config` as well.

```ruby
result = anthropic.messages.count_tokens(
  model: "claude-sonnet-5-6",
  messages: [{role: "user", content: "give me a famous number"}],
  output_config: {format: Output}
)
```